**Briefing: the Barcode Generator plugin for Claude**

Barcode Generator is a plugin on the Claude marketplace, listed at claude.com/marketplace/plugins/barcode-generator. Its main job is label making. It takes a list of products, or of other things, and turns that list into barcode labels ready to print, with names and prices on them. Three printing options are named for those labels: Avery sheets, plain paper and a label printer.

*Other outputs.* Sheets of labels are not the only thing the plugin produces. According to its marketplace listing, Barcode Generator can also make any of the following:

- a Wi-Fi card
- a sign carrying a QR code
- a label for a shipping case
- one UPC, EAN or ISBN code, delivered as an SVG

The last item differs from the label workflow in two ways. It covers a single code rather than a whole list, and its output is described by a file format, SVG, rather than by the material it is printed on.

*What is included.* Two components come with the plugin. The first is called Pagespool for Zint, and it connects to api.pagespool.com. The second carries nearly the same name as the plugin itself, written in lowercase with a hyphen: barcode-generator. The marketplace page shows both under the heading "What's included" and offers an "Add to Claude" link.